An application using the C#, Java, PHP, Ruby or Rust SDK can throw an error on reading a session's state after its agent is paused on a self-hosted Claude Managed Agents server. During the pause, sessions that haven't ended no longer report a string. They report an object resembling the agent's status. The affected field is `status`, which C# and Go spell `Status`.